**Q: I assumed one Shopify inventory call returns stock levels for the whole catalog. Is that how the Small Business plugin's inventory planner fetches them?**

A: It doesn't work that way. According to the inventory-planner skill in Anthropic's Small Business plugin, the Shopify `get-inventory-levels` call takes one `productId` per call. The skill therefore loops over the products that the run needs, making a separate call for each product. What it collects from those calls is inventory levels per variant per location. For the call shapes, the skill's reference file `data_sources.md` points to a shared file in the plugin, `../../../shared/connector-call-shapes.md`.